The Python SDK client `AnthropicGoogleCloud` has to know two things to call Claude Models on Google Cloud (Anthropic managed): which Google Cloud project to use and which Anthropic workspace. Both come from the environment of the terminal that runs the code:

```bash
export ANTHROPIC_GOOGLE_CLOUD_WORKSPACE_ID="wrkspc_01AbCdEf23GhIj"
export ANTHROPIC_GOOGLE_CLOUD_PROJECT="my-project-id"
```

The values shown are placeholders. If the client says the workspace ID is missing, set both variables again in that terminal.